**Worked Example: From Multi-Camera Interviews to a Vertical Cut with Eddie AI**

Suppose an editor has several interviews, each filmed by two cameras, and uses Eddie AI, a plugin from the Claude marketplace. The plugin's listing presents it as a way to turn hours of interview footage into a cut that can be finished in Premiere Pro, DaVinci Resolve or Final Cut Pro (FCP). The editor works through the three example requests that the listing itself supplies.

Footage of one scene from several cameras is called multicam footage, and two of the plugin's listed tools carry that term in their names: `create_multicam_group` and `assign_media_to_multicam_group`.

The editor's first request to Claude is "Find every answer about pricing." The listed tools that concern transcripts, the written text of the interviews, are `find_transcript_segments` and `correct_transcript`.

Next comes a request for a short piece: "Make a 90-second story that opens on the strongest line."

The last request is "Cut a vertical version with captions." Captions appear by name in `add_captions`, one of seven listed tools that start with `add_`. The other six are `add_break`, `add_brolls`, `add_comment`, `add_graphic`, `add_music_track` and `add_watermark`. The listing gives the tool names only and does not say which tools a particular request calls on.